**Lawyer referrals named by the launch-review skill**

The launch-review skill of the product-legal plugin, in Anthropic's claude-for-legal GitHub repository, tells non-lawyers who need to find a lawyer that their professional regulator's referral service is the fastest starting point. It names the state bar in the US, the SRA or Bar Standards Board in England & Wales, and the Law Society in Scotland, Northern Ireland, Ireland, Canada or Australia. Elsewhere it points to the jurisdiction's equivalent.